Hye-jin Bangura leads an engineering team and has a stand-up in twenty minutes. She needs to know which sprint work is late and what is blocked, and she does not want to learn a query syntax to find out.

With the monday.com plugin for Claude Cowork, she asks in plain, natural language. The plugin's listing offers two example requests aimed at status reporting. The first fits her stand-up: "What's overdue on my sprint board - show a status breakdown and flag any blockers". The second suits a weekly review: "Summarize this week's activity on the Product board and flag anything that's stuck". Hye-jin can type either one as written or swap in her own board's name, because the listing's instruction for using the plugin is simply to ask in plain language.